**Q: We'd like our Claude Managed Agents to run in sandboxes that we host ourselves. Does the Python SDK help with that, and does memory come into it?**

Yes to both. Version 0.103.0 of the Anthropic Python SDK, released on 2026-05-19, added support for self-hosted sandboxes in Claude Managed Agents, along with sandbox helpers in the client. Memory for self-hosted sandboxes came three months later: version 0.125.0, released on 2026-08-19, added self-hosted sandbox memory. That August release also added web search config for Managed Agents. A project pinned somewhere from 0.103.0 through 0.124.0 therefore has the sandbox helpers but predates both of the 0.125.0 additions.